A home-renovation estimator imports half-finished customer conversations from a partner company and continues them on Claude Fable 5.2. The developer suspects some earlier reasoning isn't reaching the model, but the calls all succeed and his logs show nothing unusual.

Thinking blocks from Claude Fable 5.2 and Claude Mythos 5.2 work only in the producing account or a linked one, and the API drops those sent by another account without failing the request. A beta header makes the drops visible. On the Claude API and on Claude Models on Google Cloud (Google managed), he sends:

```text
thinking-binding-controls-2026-08-01
```

With that beta header, the response lists each dropped block in `input_transformations`, marked with:

```text
reason: "organization_binding_mismatch"
```

Logging entries with that reason tells him which imported conversations lost blocks because a different account produced them.